A technical writer changed a few lines in an existing Claude Cookbooks notebook and reran only the cell he edited. He wonders what he will have to vouch for when he submits the change.

The Testing section of the pull request template in the GitHub repository anthropics/claude-cookbooks asks him to describe how he tested his changes and then presents two checkboxes:

```markdown
## Testing

<!-- Describe how you tested your changes -->

- [ ] I have tested this cookbook/change locally
- [ ] All cells execute without errors
```

The first box confirms that the testing happened locally, on his own setup. The second speaks of all cells, the individual runnable blocks of a notebook, so rerunning a single one does not support it. He runs the whole notebook, sees that no cell raises an error, writes a short account of what he did, and ticks both boxes.